Aircraft mechanics query a 130,000-token maintenance manual through a tablet app on Claude Haiku 5.5. The developer stores the manual with prompt caching, which reuses previously processed prompt content, and reasons that only the short new question should count toward the prompt's size.

That reasoning fails for this model. Claude Haiku 5.5 is priced by prompt length and has two sets of prices, with the higher set charged on any request whose prompt is over 100,000 tokens. Prompt length counts all of a request's input tokens, including cache reads and cache writes. Every question sent with the full manual is therefore over the threshold and pays the higher prices, even when most of the prompt is a cache hit. To stay in the lower set, the app has to keep the whole prompt, cached portion included, at or under 100,000 tokens.